A Python job that manages the GitHub repositories of a Claude Tag Bundle does two things: it reads the current lists and it replaces them. Either call begins with the Bundle ID, which has the prefix `capp_`. Reading both lists takes one call to `retrieve`. Replacement goes through `update`, which accepts `repositories=[...]` and `read_only_repositories=[...]` and overwrites the lists it receives. The methods sit under `client.beta.organization.claude_tag.bundles.repositories`, in the Claude Tag API beta for Claude Enterprise organizations.

```python
client = anthropic.Anthropic()

result = client.beta.organization.claude_tag.bundles.repositories.retrieve(
    "capp_011CZkZjLP1cWxj5EtMmdgbq"
)

for repository in result.repositories:
    print(repository)
```